**Changing permissions while a Claude Code hook approves a request**

A hook that approves a tool request in Claude Code can, in the same answer, add a permission rule, switch the permission mode, or alter the working directories. These changes are written as permission update entries. Their format matches the updates Claude Code suggests in the `permission_suggestions` input field, so returning a suggestion as is works. Only an `"allow"` answer from a `PermissionRequest` hook can carry them, as an array in the `updatedPermissions` field of the `decision`.